Pennsylvania's PROMISe handbooks and per-provider-type billing-guide PDFs were found via `site:` search, because the index's link list was broken on the new pa.gov site, according to the state Medicaid policy checklist in the fraud-detection skill of Anthropic's anthropics/healthcare repository. The checklist describes Wisconsin's ForwardHealth Online Handbook as a portal app with an AMA license click-through and no static index. Its per-section archival PDFs at `/kw/pdf/<slug>.pdf` can still be fetched with the command-line tool curl, without a login.